**`slch_`, `slws_` and Slack's IDs: which goes where**

`slch_` and `slws_` are Claude Tag's own ID prefixes, for channels and workspaces. In Anthropic's Terraform provider they differ from Slack's IDs in placement:

| ID | Where it goes |
|---|---|
| `T01ABCD2EFG`, `C0123456789` (Slack) | a channel's `slack` attribute |
| `T01ABCD2EFG` (Slack) | the workspace data source's `find_one_by` |
| `slch_` | a channel `import` block |
| `slws_` | a workspace `import` block and the workspace resource's `id` |

Claude Tag's API is a beta for Claude Enterprise organizations only.